**Q: I never set any permission on the custom tool I created through the API. Which one does it have, and can I run it as soon as the agent calls it?**

It has `always_allow`, the default for a custom tool created through the API in Claude Managed Agents (beta, header `managed-agents-2026-04-01`). For a tool on that permission, a client can start the work as soon as the `agent.custom_tool_use` event, which announces the agent's call, shows up on the stream.

That shortcut has a limit. A client that executes immediately and never checks the call's permission outcome is suitable only for tools on `always_allow`. If your tool ends up on another permission, don't reuse that client as is: it needs to check each call's permission outcome.